The default `anthropic` value of `inference.provider` can serve a model gateway that you run, not only the Claude API. On a self-hosted Claude Managed Agents server, this works when the gateway accepts the same requests as the Claude API and uses one long-lived credential. Put the gateway's address in `ANTHROPIC_BASE_URL` and its credential in either `ANTHROPIC_API_KEY` or `ANTHROPIC_AUTH_TOKEN`. Choosing the token means deleting `ANTHROPIC_API_KEY` in that same change, or the gateway is sent that key instead. The key sits in `.env` on Docker Compose and in the `cma-server-upstream` Secret on Kubernetes, where `earlierNames: true` in the server values file gives the Secret another name.